A scuba instructor cares about the sea but cannot name a single group that protects it nearby. Her brother, new to Denver, wants to know who helps people without housing there. Neither has an organization in mind.

Both questions suit the Benevity connector in Claude, which searches Benevity's nonprofit database and is available on paid Claude plans. For interest-based discovery, she starts from a cause:

```
Find nonprofits working on ocean conservation in the Pacific Northwest
```

For local charity research, he starts from a place and a community need:

```
What community organizations serve homeless populations in Denver?
```

Claude can search by cause, location, or keyword, and the connector supplies profiles and direct website links.